What should a helper agent inherit from its parent? A developer of a restaurant point-of-sale system copies the parent's full chat history and tool list into every helper, including the tool that spawns more helpers.

Anthropic's orchestration mode example (Claude API, Python SDK, `claude-opus-5-6`) gives each subagent a clean start. `run_subagent(model, prompt)` opens a new conversation containing only the subtask prompt as a user turn, with a system prompt of its own and two tools:

```python
messages = [{"role": "user", "content": prompt}]
# in each request:
#   system=subagent_system
#   tools=[BASH_TOOL, REPORT_TOOL]
BASH_TOOL = {"type": "bash_20250124", "name": "bash"}
```

`REPORT_TOOL` defines `report_findings`, which delivers the subagent's findings and ends its task. The Workflow tool, which fans work out to parallel agents, is absent from this list. The example's bash handler has no sandbox: commands run with the launching process's permissions.